Someone preparing FDA submission documentation for an investigational product, or someone who types "Help me design a clinical study", is in one of the situations meant to call up Anthropic's clinical-trial-protocol-skill. The same applies to "Research similar trials for [intervention]", "Generate protocol for [device/drug]" and "Create a clinical trial protocol". These triggers are written into the skill's description in its SKILL.md file, in the anthropics/healthcare GitHub repository.